Kwame maintains a newsroom app where reporters see the pages Claude found on the web. His display code crashes on some results because it expects every page to carry an age.

In the Claude Messages API, each result comes back as a `WebSearchResultBlock`. It has `type: "web_search_result"`, three string fields (`encrypted_content`, `title` and `url`), and `page_age`, which is a string or null. Kwame's code needs to handle the null case.

When his app sends a result as input, it uses `WebSearchResultBlockParam`. The fields match, except that `page_age` is optional there, so this is a valid input block:

```json
{
  "type": "web_search_result",
  "encrypted_content": "...",
  "title": "Council approves budget",
  "url": "https://example.com/budget"
}
```